**Q: New here. I want my back end to call Claude, and my company pays for it. I saw something about registering an OAuth app first. Is that a required step?**

No, you can skip it. When you call Claude for your own product using credentials that belong to your own organization, a Claude Platform OAuth app isn't needed.

Claude Platform OAuth (in beta) solves a different problem: having other people approve your product's requests with their Claude accounts. You would register an OAuth app for features like Signing in with Claude, where users log in to your product with a Claude account, or Linked billing, where customers pay for usage through their own Claude organization. Neither describes your case, so regular authentication with your organization's credentials is the route to take.